The source files of an open typeface are kept in a GitHub repository, and the small foundry behind it accepts changes only as pull requests. A designer would like an agent to correct spacing values across dozens of glyph files. So far she has zipped the folder, sent it over and committed the returned files herself.

GitHub access in Claude Managed Agents covers both halves of that chore from within a session. For the code, repositories are mounted in the sandbox, the place where the agent uses its tools, so the agent can work on the glyph files there. For pull requests, the session uses the GitHub MCP server.

With the typeface repository mounted and the GitHub MCP server available, the agent edits the spacing values and proposes them as a pull request for the foundry's usual review.